# Worked example: passing an API key and a directory to an MCPB server

Suppose a Node MCP server, packaged as an MCPB bundle with a v0.4 manifest, needs two values from the person installing it: a service API key and a directory to expose. The format is the one described by the `build-mcpb` skill of the `mcp-server-dev` plugin.

The first half of the job is declaring the settings in `user_config`, the block for install-time settings. Every entry needs a `type`, a `title` that labels the form input, and a `description` that appears as help text beneath it. The allowed types are `"string"`, `"number"`, `"boolean"`, `"directory"` and `"file"`.

```json
"user_config": {
  "apiKey": {
    "type": "string",
    "title": "API Key",
    "description": "Your service API key. Stored encrypted.",
    "sensitive": true,
    "required": true
  },
  "rootDir": {
    "type": "directory",
    "title": "Root directory",
    "description": "Directory to expose to the server.",
    "default": "${HOME}/Documents"
  }
}
```

Because `apiKey` is marked `"sensitive": true`, its value goes into the OS keychain and is masked in the UI. The schema has no property called `secret`.

Wiring is the second half. MCPB creates no prefixed environment variables and has no `MCPB_CONFIG_*` convention, so each value is mapped by hand in `server.mcp_config.env`:

```json
"env": {
  "API_KEY": "${user_config.apiKey}",
  "ROOT_DIR": "${user_config.rootDir}"
}
```

The server sees precisely the names on the left, so it reads the directory as `process.env.ROOT_DIR`.

`${user_config.<key>}` resolves to what the user entered at install time. It is one of three substitution variables, alongside `${__dirname}` (the absolute path of the unpacked bundle directory) and `${HOME}` (the user's home directory). Inside the `server` block, all three work only in `mcp_config.args` and `mcp_config.env`.